While writing a handover note, a developer at a solar installation company types "certificates are fully automatic" next to the connection between Claude and the internal job-quoting tool. She installed it with a setup token and has never touched a certificate since.

The note needs a correction. For MCP tunnels in Claude Enterprise, you replace the certificate authority (CA) in time under any certificate option, and that includes the setup token. What the setup component of the tunnel stack (the deployed tunnel software) renews for her is the server certificate. CA expiry is a separate matter that belongs to her team.

The same duty holds under "your own CA" and "your own server certificate". Her note should name who tracks the CA's expiry date and who replaces the CA before the deadline, which the MCP tunnels guidance titled "Track expiry dates" covers.